# Speculative prompt caching: moving cache work ahead of the question

Time-to-first-token (TTFT) is the delay between sending a request to the Claude API and receiving the first piece of the response. Speculative prompt caching, a pattern published in the Claude Cookbook on May 15, 2025, shortens that delay by warming up the prompt cache while the user is still working out what to ask.

The pattern is easiest to understand next to ordinary prompt caching. In the ordinary sequence, the user types a question and submits it. Only at that point does the application call the Claude API, and that one request has two jobs: it loads the context into the cache, and it generates the response. The seconds spent typing go unused, and the user waits for both jobs after pressing submit.

The speculative sequence has four steps:

1. The user starts typing, and cache warming begins immediately.
2. The user keeps typing while the warming completes in the background.
3. The user submits the question.
4. The Claude API generates the response from the warm cache.

Loading the context still happens, but it overlaps with typing time instead of following the submission.

The pattern depends on the order in which information arrives. The application needs to hold the large context before it holds the question, since the context is what gets sent early. The Claude Cookbook example illustrates this with source code: it downloads `btree.h` and `btree.c`, the SQLite b-tree implementation, about 150k tokens in total. It simulates three seconds of typing, after which the user asks, "What is the purpose of the BtShared structure?" The two files are ready at the start of those three seconds, so warming can begin without knowing the question.